A freelance developer has taken on a tutoring website where students and teachers meet over live video built with Zoom's developer tools. Things break in different ways on different days, and she wants Claude to help her sort through the failures without her reading every page of documentation first.

The Zoom plugin fits this need. It is a partner-built Claude plugin kept in the anthropics/knowledge-work-plugins repository on GitHub, under `partner-built/zoom-plugin`, and it is meant for planning, building and debugging Zoom integrations. She installs the directory as a local Claude plugin. Its `video-sdk` skill includes a troubleshooting reference, `skills/video-sdk/references/troubleshooting.md`, which collects common Zoom Video SDK issues and solutions across all platforms. The reference groups problems into failed session joins, no video, no audio and web-specific issues, and pairs each symptom with a possible cause and a solution.